For end customers to get zero data retention (ZDR), two platforms have you accept a set of terms. Those platforms are Claude Models on Google Cloud (Anthropic managed) and Claude Platform on AWS, both of which hold user profiles in your own organization on the platform. Acceptance happens in the Verification Portal, and what you accept there is called the **Platform Zero Data Retention terms**.